**Why Claude Desktop on 3P devices hold a client certificate twice**

Two components on a Claude Desktop on third-party (3P) device talk to a self-hosted LLM gateway, and they find certificates differently. Claude Code, which runs the sessions, loads the certificate and its private key from PEM files. The app's own requests, **Test connection** among them, rely on the operating system's certificate store (on macOS, the keychain). Both locations should be ready on every device ahead of the connection test. This double installation applies when the gateway demands a TLS client certificate, known as mutual TLS or mTLS.